# A tutor's note: matching a student's difficulty to a request for Claude

Students get stuck in different ways, and Claude's inline visuals, the diagrams, charts and tools it draws inside a chat answer, can be pointed at each one. Have students use claude.ai on the web or a desktop app, because mobile is not supported yet. Any plan works while the feature is in beta.

**"I read the steps, but I can't see how it runs."** Cycles, cascades and ordered sequences have moving parts, and a static diagram captures a single frame. The student should ask Claude to show the mechanism step by step as something interactive.

**"I keep rereading this paragraph."** When a passage describes a shape, structure or sequence without a figure, the student pastes it into the chat and asks Claude to draw what the words refer to. The explanation is unchanged, and the missing picture is supplied.

**"I follow it on paper, but I haven't tried it."** This student needs a practice tool with the explanation right beside it. Claude can build a quiz that shows where the answers go wrong, a simulation with inputs to change, or a problem that responds as it is worked.

Two points belong in every session. First, each visual is made for the student's own question and is not taken from a verified source, so it can be mistaken in ways textbook figures usually are not. Students should view it skeptically and confirm it against a real source before treating it as authoritative. Second, a student who wants to reopen the interactive version later, or share it with a study partner, should ask Claude to turn the visual into an artifact.